Curative, the health insurer that signs provider contracts with its Claude-based agent Gwen, has a best practice for when an agent gets something wrong: plan for it, and compare it with the alternative. CTO Isaac Turner put the standard this way: "The bar isn't perfect. The bar is, if you had a thousand people signing contracts, how many mistakes would they make that you regret?"